**Q: We run a field service company on Techpool. Is there any way to work with our Techpool data from inside Claude?**

Yes. The Claude marketplace lists a plugin called Techpool that brings Techpool field service operations into Claude. Its listing names seven areas of work: missions, schedules, field work reports, timesheets, expenses, invoices and clients. The range runs from field-facing records, such as missions and field work reports, to billing-related ones, such as expenses and invoices. The plugin reaches all of these through the Techpool MCP connector, which is the link between Claude and Techpool. The listing is at https://claude.com/marketplace/plugins/techpool and has an "Add to Claude" link.